In a planning meeting, someone proposes ending any run of the newsroom's fact-checking agent after a round number of calls, because the figure "sounds about right". The agent uses the Claude API, and the team has records of past runs.

Those records should be consulted before any limit on tokens, calls or seconds is set. The developer makes two counts against the proposed figure: how many recorded tasks the limit would have ended, and how many of those tasks were answered correctly. The second count shows how many good fact-checks the limit would have thrown away, since a stop that fires costs an answer.

The limit then goes above what healthy tasks need. The same replay applies whether the candidate is `max_tokens`, a cap on calls per task or a task timeout. Afterward the team checks the eval, its test set of tasks, because pressure to finish can also cost quality.